`sandbox.network.allowUnixSockets`, Claude Code's list of permitted socket paths, is ignored on Linux and WSL2. The sandbox's seccomp filter there can't inspect socket paths, and it blocks `socket(AF_UNIX, ...)` calls. Permitting Unix sockets on those platforms takes `sandbox.network.allowAllUnixSockets` instead. That key opens every Unix socket, the Docker socket included, which can give a sandboxed command control of the host.